A developer at a game studio has an agent that operates a level editor on screen. She then lets it run shell commands and modify config files, and assumes the overhead she already measured covers these additions. Her input counts go up.

On Claude Platform, tools used next to computer use carry their own token costs. That holds for the bash tool and the text editor tool. On Claude 4.7 and later models and Claude Mythos Preview, the bash definition adds 325 input tokens and `text_editor_20250728` adds 974. On Claude 4.6 and earlier models, the figures are 244 and 745.

Browser use follows the same rule. If she pairs it with the computer use tool, the bash tool, the text editor tool or tools she defines herself, each of those has a token cost of its own that belongs in her estimate.